A junior planner drafts an email that says the firm only charges one advisory fee, that a certain account is tax-free, and that readers should act now before it's too late. Clients in fact bear other costs too.

Three patterns here appear among the language red flags in the SEC compliance checklist of Anthropic's Claude for Financial Advisors plugin, a snapshot as of July 2026. One is a fee statement that omits material fee components, such as "we only charge X" when other costs exist. Another is a tax or legal conclusion stated as a certainty, such as "this is tax-free" without qualifiers or scope. The last is an urgency or pressure tactic, such as "act now before it's too late."

The planner's rework names the omitted costs, qualifies the tax statement and drops the pressure line.